**Looking up a chat file without downloading it**

To learn about a file referenced in chat messages without transferring its bytes, a Claude Compliance API client makes a metadata-only request. That request goes to the endpoint named Get file metadata, at `GET /v1/compliance/apps/chats/files/{claude_file_id}`. No file content is included in what comes back. A client that does need the actual bytes calls the sibling `/content` endpoint instead, so describing a file and downloading it are two separate operations.